A reader who stops at a single flag in an estate brief needs to see the attorney referral right there, so a not-legal-advice note at the top of the file is no substitute for it. For that reason each mismatch, in any tier, closes by recommending that the advisor bring in the household's estate attorney before advising the client, identified by name if a source supplies one. The referral takes the place of a fix and matters most on High flags. This rule belongs to the estate-and-tax-brief skill in Anthropic's Claude for Financial Advisors plugin.